Max Charas, Senior Staff Engineer at Spotify, commented in Anthropic's case study on the background coding agent that Spotify built with the Claude Agent SDK. "Our engineers are now able to execute fleet-wide migrations at a pace that simply wasn't possible before," he said. Charas regarded the result as a promising sign of how AI can reduce the complexity of maintaining large code bases.